The law-student plugin in Anthropic's claude-for-legal repository maintains five things for a student: a profile (classes, exam dates, weak areas, learning style), a study plan, per-subject outlines, flashcard buckets and a practice-exam log. Its setup interview, the `cold-start-interview` skill, learns the student's study style, subjects and exam schedule and writes them into a plain-text file that the plugin reads from every time. Everything recorded there can be changed later.